**What is the `memory-migration` actor in my Compliance API Activity Feed?**

*I'm seeing memory activities attributed to a system instead of a person, while older ones of the same kind name the user. Why the mismatch?*

Those entries come from Anthropic's bulk migration off the legacy memory experience. Since September 28, 2026, the Claude Compliance API Activity Feed records a `system_actor` on memory activities from that migration, and the actor's `service` is `memory-migration`. Before the change, the same activities carried a `user_actor` for the user who owns the memory. Activities already recorded were not relabeled, which explains the mismatch: earlier migration entries still show the memory's owner as a `user_actor`, and later ones show the system.